Moving a workload from an API key to tokens from its identity provider does not change how Claude API traffic is limited or counted. Rate limits and usage attribution still come from a workspace, just as they do for a key. Which workspace is never ambiguous, because the token Anthropic returns from the exchange is scoped to exactly one. This holds for all federated tokens issued through Workload Identity Federation.